If you're allowed to change a Google Cloud project's IAM policy, you can authorize yourself for local development against Claude Models on Google Cloud (Anthropic managed) without asking anyone else. The grant takes three inputs: the ID of the project, the email address of your Google account written after `user:`, and the role that callers need, `roles/claude.user`. With your own project ID and address in place of the examples, the gcloud command is:

```bash
gcloud projects add-iam-policy-binding my-project-id \
  --member="user:you@example.com" \
  --role="roles/claude.user"
```